Step 5 of Sign in with Claude (beta), which creates or links the account, changes when a logged-in user adds Claude as a login method. Skip the email lookup and store the ID token's `sub` claim, the user's identifier for your OAuth app, on the account the user is adding Claude to. If a different account already has that `sub`, show an error instead. Once you have linked the account or shown an error, delete the stored account ID, `state`, `nonce`, and code verifier so that nobody can reuse them.